The clean-data-xls skill, part of Anthropic's anthropics/financial-services repository, allows Claude to overwrite spreadsheet data in place with computed values in only two cases. One is when the user explicitly asks for it. The other is when no sensible formula equivalent exists, and the skill's example of that is encoding or mojibake repair, the fixing of garbled characters.